**`elicitation: {form: {}, url: {}}` in Claude Code**

`elicitation: {form: {}, url: {}}` is a client capability that Claude Code sends when it connects to an MCP server. It tells the server that both elicitation modes are available for requesting user input mid-task: form mode, a dialog with server-defined fields, and URL mode, a link opened in the browser. Claude Code declares it on connections that use MCP protocol revision 2026-07-28. From Claude Code v2.1.287, it also declares it on earlier revisions (2025-11-25 and older) to stdio, `sse`, `http`, and `ws` servers in a user's Claude Code MCP configuration.

```text
elicitation: {form: {}, url: {}}
```